**Q: Our in-house OIDC provider publishes its signing keys at a public endpoint but doesn't serve `/.well-known/openid-configuration`. Are we locked out of Workload Identity Federation?**

You can still use it. Set the federation issuer's JWKS source to `explicit_url` and point it directly at your JWKS endpoint. The JWKS source tells Anthropic how to get the public keys that verify your JWT signatures, and it has three modes:

- `discovery` is the default, for any provider that serves `/.well-known/openid-configuration` at its issuer URL.
- `explicit_url` points straight at a JWKS endpoint.
- `inline` lets you upload the key set, for issuers that aren't reachable from the public internet, such as a private Kubernetes cluster.

Because Anthropic fetches the JWKS URL, it must be `https` on port 443, with a public DNS hostname that resolves to public IP addresses.